`invoice-chase` and `contract-review` are two skills in Anthropic's Small Business plugin that receive email from the inbox-manager skill. A customer's reply about an overdue invoice goes to `invoice-chase`, which owns the collection thread and the payment arrangement. An email with a contract, NDA, MSA, or agreement attached goes to `contract-review`, which flags non-standard terms and produces a redline.